**Gateway credential or required sign-in: Claude Code allows only one**

When an administrator's managed settings force a particular login and you also have an LLM gateway credential configured, Claude Code cannot use both together. You can settle it yourself by dropping the credential, whether it is in `ANTHROPIC_AUTH_TOKEN`, `ANTHROPIC_API_KEY`, or `apiKeyHelper`, and signing in the way the policy demands. If you need the gateway credential instead, the change belongs to your administrator, who has to take three keys out of managed settings: `forceLoginMethod`, `forceLoginOrgUUID`, and `forceLoginGatewayUrl`.